Two co-founders of a travel startup disagree. Tomás wants every request in their itinerary app to go to the smartest Claude model so nothing ever looks weak. Lena wants the cheapest one everywhere to protect their runway.

Both defaults carry a risk, because the model named in the `model` parameter of a Claude API call affects quality and cost at once. Defaulting to the smartest model can produce an API bill that surprises them. Defaulting to the cheapest can produce output that doesn't hold up.

They can settle it with an evaluation: 20 or 30 representative inputs from their real workload, scored against what good output means for the app. They run those through Claude Haiku 4.5 (`claude-haiku-4-5`) first, move to Claude Sonnet 5 (`claude-sonnet-5`) if quality falls short, and use Claude Opus 5 (`claude-opus-5`) only when the task needs it.